A district developer testing lesson materials types three lab steps into one text string, each on a new line with a dash in front. In the Word file they appear as a single crowded line.

The `k12-lesson-differentiation` skill (anthropics/k12-teacher-skills) explains the cause in its rules for the Word path, where a renderer turns `differentiation.json` into documents. A paragraph collapses line breaks, so bullets written inside it run together into one line. The skill says never to write bullet characters (•, -) inside a `text` string and to use a `list` block instead, with each entry in `items`:

```json
{"type": "list", "ordered": true, "items": ["Measure the water.", "Add the salt.", "Record the result."]}
```

Setting `ordered` to `true` suits a numbered sequence such as procedure steps, and other lists are left unordered.